Which metric do the split scores in a Claude Platform hillclimb report measure? The title of the score-by-split chart tells the reader, because it comes from the id of the metric over which the `test`, `val` and `train` scores were computed. In `state.json` that id is the optional field `summary.headline_metric`. Of the three splits, the one treated as the headline and shown with CI (confidence interval) bars is `summary.test`.